**Q: Some state Medicaid sites are just hubs of specialty sub-pages. Presumably the fraud-detection skill's crawl follows every one of them to be thorough?**

It does not. `state-policy/CRAWL.md`, in the fraud-detection skill of Anthropic's healthcare plugin (anthropics/healthcare), says outright, "Don't crawl exhaustively". When a state's index page is a hub, meaning it links to per-specialty sub-pages, Claude is told to follow only 2–3 of them and capture the PDF links there. It should choose those most relevant to the skill's detectors, the deterministic checks run over claims, and the file names five such areas: Transportation/NEMT, Personal Care/HCBS, Physician, Pharmacy and DME. The target is about 10–20 documents per state.